A food truck operator has a short break before the lunch rush and needs to pick from eight graphics for upcoming posts. Watching them trickle in one at a time would use up the break.

The social-content-engine skill in Anthropic's small-business plugin tells Claude to generate Canva designs in parallel rather than sequentially. Its reasoning is that producing designs one at a time makes the owner wait through N round trips instead of one; its bad example has an owner watching eight designs arrive in "a slow drip for 10 minutes."

The sequence it prescribes is to fire all designs in the current batch at once and poll all jobs concurrently. Once every job is complete, Claude exports each design, verifies it visually, and only then presents the batch for selection.